An operations lead at a retailer has several credential stores for agents and wants to label each one, for example by the environment it belongs to. He needs to know how many labels fit and how long each can be.

The `anthropic_beta_vault` resource in the Anthropic Terraform provider (public beta) manages a vault, which stores credentials for use by agents during sessions. Its optional `metadata` argument attaches arbitrary key-value metadata to the vault. The type is Map of String, so each value is a string.

```terraform
resource "anthropic_beta_vault" "example_beta_vault" {
  display_name = "Example vault"
  metadata     = { environment = "production" }
}
```

Three limits apply. A vault can carry a maximum of 16 pairs, each key can be up to 64 characters, and each value can be up to 512 characters. A plan for 20 labels on one vault would have to be cut to 16.